**My executor hit an exception during a browser action. What do I send back to Claude?**

With the browser use tool on the Claude API (`browser_toolset_20260801`), your application runs each call, so it also reports each failure. Answer with an ordinary error `tool_result` that has four properties: `is_error` is `true`, the content is text describing what went wrong, `"toolset_name": "browser"` is echoed, and there is no `browser_state` block (the structured tab report that successful results can carry).

```json
{
  "type": "tool_result",
  "tool_use_id": "toolu_01LeUTyqkhRxBFq1QTG3pkwN",
  "toolset_name": "browser",
  "is_error": true,
  "content": "Error: Navigation refused. Only http and https URLs are allowed."
}
```

The `tool_use_id` is the ID of the call that failed.